Behind a print shop's ordering assistant sits a cleanup layer of forty lines. The developer wrote it in case Claude's function arguments arrive in a different shape from the one the order system expects, such as a copy count that isn't an integer.

Strict tool use on Claude Platform addresses this: it makes Claude's tool calls follow the schema you wrote. A custom tool is one you define yourself, with an `input_schema` describing its arguments. Adding `strict: true` to that definition turns the feature on:

```json
{
  "name": "create_print_order",
  "description": "Create a print order for a product.",
  "strict": true,
  "input_schema": {
    "type": "object",
    "properties": {
      "product": { "type": "string" },
      "copies": { "type": "integer" }
    },
    "required": ["product", "copies"]
  }
}
```

The definition goes in the `tools` list of the Messages API request. The shop's application still runs each call and sends back a `tool_result`.